A freight broker's quoting tool needs two outside systems. Carrier rates come from a hosted Model Context Protocol (MCP) server with a URL, and only its tools matter. Route spreadsheets come from a small MCP program that starts on the broker's own laptop and talks over stdio. The developer wonders whether one approach covers both.

Claude Platform has a different fit for each. The Claude API's `mcp_servers` parameter lets Claude connect directly to remote MCP servers. It suits the rates server, because that server is reachable by URL and tool support is all that is needed.

The laptop program calls for the MCP helpers in the Anthropic TypeScript SDK, imported from the beta module `@anthropic-ai/sdk/helpers/beta/mcp`. They convert MCP types to Claude API types. The helpers are the choice for local servers, and also whenever the app needs MCP prompts, MCP resources or more control over the connection.